`/brand-voice:discover-brand`, from Tribe AI's Brand Voice plugin for Claude Cowork, follows the discover-brand skill's instructions through six steps:

1. Check `.claude/brand-voice.local.md` for settings.
2. Validate platform coverage.
3. Briefly confirm scope with the user: which platforms, and whether to include transcripts.
4. Delegate to the discover-brand agent for an autonomous 4-phase search.
5. Present the structured discovery report.
6. Offer next steps.